**How long is the signed assertion valid when Claude Tag does a JWT-for-token swap?**

It's valid for 300 seconds unless you set another value. In the Claude Tag API (beta, Claude Enterprise organizations only), the `oauth2_jwt_bearer` credential type fits services that issue access tokens in exchange for a signed JSON Web Token (JWT), as RFC 7523 describes. Claude Tag signs the JWT with RS256, exchanges it at the URL in `token_endpoint`, and adds the resulting access token to Claude's request in the `Authorization` header.

The optional `jwt_lifetime_seconds` field in `auth` controls how long the JWT is valid. It's an integer from 1 to 3,600. If your provider wants shorter assertions, send something like `"jwt_lifetime_seconds": 120`.